# Comparison: own Contributions and third-party work under the claude-tag-plugins CLA

Contributors to Anthropic's claude-tag-plugins GitHub project sign the Individual Contributor License Agreement v2.2. It distinguishes a Contribution, which is original work the contributor intentionally submits to Anthropic, PBC, from work that is not the contributor's original creation. Section 6 ("Support and Warranties") addresses the former and Section 7 ("Third-Party Work") the latter.

| | Own Contribution (Section 6) | Work by someone else (Section 7) |
|---|---|---|
| Main subject | Support and warranty terms | How the work may be submitted |
| What the contributor may do | Provide support for free, for a fee, or not at all | Submit the work to Anthropic separately from any Contribution |
| Key wording | "AS IS" | "Submitted on behalf of a third-party: [named here]" |

**Own Contributions.** No support is expected beyond what the contributor chooses to offer. Unless applicable law requires it or it has been agreed to in writing, no warranty or condition of any kind accompanies the work, express or implied. The agreement spells out that this covers, without limitation, "TITLE, NON-INFRINGEMENT, MERCHANTABILITY, or FITNESS FOR A PARTICULAR PURPOSE."

**Work by someone else.** Here the terms concern disclosure. The submitter identifies the complete details of the work's source, along with the complete details of any license or other restriction they are personally aware of, including but not limited to related patents, trademarks and license agreements. The marking that names the third party must be conspicuous.

A developer who writes a plugin change and also wants to offer a file authored by another person therefore makes two separate submissions. The change goes in as a Contribution on "AS IS" terms, and the file goes in with its source, known restrictions and third-party marking.